# Design note: areas and levels in Claude Slides and Claude Design

Keyboard movement in the Claude Slides and Claude Design editors follows two structures, each with its own keys.

**Areas sit side by side.** The editor has regions such as a toolbar, the slide or the canvas, and the properties panel. F6 goes forward through them and Shift+F6 goes backward. Cmd+F6 (Ctrl+F6 on Windows) substitutes for F6, with Shift or without it.

**Levels sit inside one another.** A slide contains objects, an artboard in a design contains layers, and a group contains objects of its own. A handful of keys cover this nesting:

- From outside, Tab treats a slide, or an artboard's title, as a single stop.
- Return (Enter on Windows) descends into a slide, an artboard, or a group. On a text box, it starts editing.
- Tab and Shift+Tab travel sideways among things on the same level. On a slide, Tab never carries you off the slide.
- Shift+Return rises exactly one level per press.
- Escape ends text editing, and after that it takes you out to the slide, or out of the artboard.

The two upward keys suit different needs. Someone inside a group who wants to work on the group's neighbors presses Shift+Return once. Someone finished with the slide or artboard presses Escape.

**Screen readers use the same keys.** Return remains the way into a slide or an artboard, and it also chooses what to comment on. Buttons respond to Return or Space.